**Q: How do I set a task budget on a Claude request in C#? I've been building everything on `client.Messages` and can't work out where it goes.**

Task budgets are a beta feature in the Claude C# SDK, so the request moves to `client.Beta.Messages.*`. That path uses the beta types, including the `MessageCreateParams` defined in `Anthropic.Models.Beta.Messages` rather than the one in `Anthropic.Models.Messages`.

Two types are involved. `BetaOutputConfig` is the configuration object, and its `TaskBudget` property takes a `BetaTokenTaskBudget`. The assignment inside `BetaOutputConfig` has the shape `TaskBudget = new BetaTokenTaskBudget { ... }`, where the braces hold the budget's settings. The `Beta` prefix on both class names matches the beta client path that they are used with.